**I've seen AccuWeather's RealFeel number before and like it. Am I right that it carries over to the Claude plugin, and does radar come along too?**

That's right on both counts. AccuWeather's listing in the Claude marketplace names RealFeel® among the plugin's features, and it names live radar as well. Two further features appear beside them: MinuteCast® and RealFeel Shade™ Temperature, which is listed separately from RealFeel®. According to AccuWeather®, these four features (MinuteCast®, RealFeel®, RealFeel Shade™ Temperature and live radar) are there to monitor both current and upcoming conditions wherever the user is. So the AccuWeather® plugin for Claude is described as covering what is happening now as well as what is on the way.